**"Lay the groundwork" in AI Fluency for Scientists**

"Lay the groundwork" is the first section of AI Fluency for Scientists (beta), a Claude Academy course. It advises scientists to do two things before giving an AI their work: develop a plan for how they will collaborate with it, and decide what data they feel comfortable sharing with it. Learners finish with an understanding of different approaches to collaborating with AI and with rules for what they want to share.